**Q: Can I look up compliance review cases and reply to one from code? I'm on Anthropic's TypeScript SDK and don't know what the method would be called.**

Yes, through the beta namespace `client.beta.compliance.review.cases`. The reply method is named `respond`.

```ts
const page = await client.beta.compliance.review.cases.list({ ...params });
const reviewCase = await client.beta.compliance.review.cases.retrieve(caseID, { ...params });
const answered = await client.beta.compliance.review.cases.respond(caseID, { ...params });
```

`list` calls GET /v1/compliance/review/cases and returns a `BetaComplianceReviewCasesPageCursor`. `retrieve` calls GET /v1/compliance/review/cases/{case_id}, while `respond` calls POST /v1/compliance/review/cases/{case_id}/respond. Those two take the case's ID first, and each returns a `BetaComplianceReviewCase`.